Careful reasoning on every field, a limit on the overall job, and a transcript that gets summarized along the way: a crop-rotation planner needs all three, and its developer cannot tell where the settings belong in the request.

They share one object. On the Claude API, `effort` controls how thoroughly Claude reasons about each step, and `task_budget` (task budgets, in beta) sets an advisory token allowance for the whole agentic loop. Both sit inside `output_config`. In the Python SDK:

```python
output_config = {
    "effort": "high",
    "task_budget": {
        "type": "tokens",
        "total": 128000,
        "remaining": 128000 - tokens_spent_so_far,
    },
}

with client.beta.messages.stream(
    model="claude-opus-5-6",
    max_tokens=128000,
    output_config=output_config,
    messages=messages,
    betas=["task-budgets-2026-03-13"],
) as stream:
    response = stream.get_final_message()
```

The planner's own code maintains `tokens_spent_so_far` as the usage of messages it removed through compaction, excluding the summary and anything still in `messages`. The budget is a soft hint; `max_tokens` remains the enforced ceiling for each request.